Two tools at an insurance brokerage list the same uploaded files. One is a Python service that calls `client.beta.files`, and the other is a shell script that makes raw HTTP requests. After an SDK upgrade, their responses no longer look alike.

Version 1.2.0 (2026-08-27) of the Anthropic Python SDK caused the split. In that release, `client.beta.files` and `client.beta.skills` stopped sending the `files-api-2025-04-14` and `skills-2025-10-02` headers. They began returning the same generally available (GA) shapes as `client.files` and `client.skills`, with `Beta`-prefixed type names under `anthropic.types.beta`.

Raw HTTP was the exception. Requests that still sent those dated headers kept receiving the beta shapes, and the shell script still sends `files-api-2025-04-14`. The maintainer has to update the Python service to read the GA shapes, while the script's parsing stays valid for requests that carry the header.